**What the Vapi plugin's skills tell Claude about calls**

The skills in the Vapi plugin, a Claude marketplace plugin for Vapi voice AI agents, give Claude instructions on calls that are made directly through the API instead of through the Vapi connector. Connector calls need the user's approval and open by saying an AI assistant is calling on the user's behalf. According to the plugin's listing, the skills tell Claude to do the same for direct API calls. They also tell Claude to let people know when a call is recorded.